Error handling for listing Claude Message Batches in Go happens at the end of iteration, not at the call that starts it. A Message Batch holds Messages API requests that are processed asynchronously. Because the listing call assigns to one variable only, there is no error to test on that line; once the loop exits, the program asks the iterator whether something failed.

```go
iter := client.Messages.Batches.ListAutoPaging(ctx, anthropic.MessageBatchListParams{Limit: anthropic.Int(20)})
for iter.Next() {
    fmt.Println(iter.Current().ID)
}
if err := iter.Err(); err != nil {
    log.Fatal(err)
}
```

In the Go SDK, that final question is `iter.Err()` on the `ListAutoPaging` iterator.